**`The gateway is limiting sign-in attempts right now`**

Claude Code's `/login` shows this when the Claude apps gateway's per-IP sign-in rate limit is reached. Older versions show `Request failed with status code 429`, and the `/device` verification page may say `Too many attempts` to first-time users. Either `listen.trusted_proxies` doesn't cover the load balancer, so everyone shares its address, or many developers leave through one NAT or VPN egress address. Audit events with `result: rate_limited` carry the same one or few `client_ip` values. If the load balancer belongs in `listen.trusted_proxies`, list it first, then raise `rate_limits` if addresses are still shared.